**I changed teams and still get risk alerts. Can I opt out myself?**

*These come from our self-hosted Claude Managed Agents server, and I'm not an admin.*

Ask an administrator. Risk detection email goes to the addresses in the `mail.recipients` setting, so the administrator removes yours from that list and then applies the change.

Tell them to check one thing first: whether any other address remains. The server doesn't start with an empty `mail.recipients` list. If yours is the only entry, or if the goal is to end all email, the right edit is to remove the entire `mail` section instead of clearing the list.